Preserved thinking on the Claude API (models such as Claude Haiku 5.5 and Claude Fable 5.1) compares the conversation sent with the one that produced each replayed `thinking` block, but it tolerates several formatting differences. It ignores `cache_control` markers, content given as a string versus a single text block, leading and trailing whitespace of a text block, text blocks made only of whitespace, and key order. The Python script `prefix_diff.py` ignores the same things. Whitespace inside the text is the exception and counts as a change.